**Q: How would I write a strict Claude tool in Python with one required field and one optional field limited to fixed values?**

Strict tool use makes Claude's tool inputs follow your JSON Schema, and you enable it with `"strict": True` on the tool. In this Python SDK call to the Claude API, `location` appears in `required`, while `unit` is optional and restricted by an `enum`:

```python
client = anthropic.Anthropic()

response = client.messages.create(
    model="claude-opus-5-6",
    max_tokens=1024,
    messages=[{"role": "user", "content": "How cold is it in Chicago?"}],
    tools=[
        {
            "name": "get_weather",
            "description": "Get the current weather in a given location",
            "strict": True,
            "input_schema": {
                "type": "object",
                "properties": {
                    "location": {"type": "string"},
                    "unit": {"type": "string", "enum": ["celsius", "fahrenheit"]},
                },
                "required": ["location"],
                "additionalProperties": False,
            },
        }
    ],
)
print(response.content)
```

When `claude-opus-5-6` stops with the reason `tool_use`, the call's `input` strictly follows that schema.